Step 1 of `/code-review`, the command of the code-review plugin in Anthropic's anthropics/claude-plugins-official repository, launches a haiku agent to test four conditions: the pull request is closed, it is a draft, it needs no code review (an automated PR, or a trivial change that is obviously correct), or Claude has already commented on it. If any one is true, the review stops. A pull request that Claude generated is still reviewed. Earlier comments left by Claude are found with:

```bash
gh pr view <PR> --comments
```